When sessions in a Claude Code self-hosted environment (public beta on Team and Enterprise plans) can't reach the network through an authenticating egress proxy, the runner, meaning the process that hosts sessions in your network, may be answering connections `502 Bad Gateway`. It does so in three cases: the authorization source failed, it ran past the 30-second timeout, or it produced an empty value. The runner's log says why, but it redacts the command's stderr and never contains the header value. The source in question is whatever you set with `--proxy-authorization-command` or `--proxy-authorization-file`.